**Q: A long build log in my Claude Code trace stops partway through. How can I tell if it got cut, and which tool it came from?**

In Claude Code's OpenTelemetry traces (beta), the `tool.output` span event (enabled with `OTEL_LOG_TOOL_CONTENT=1`) truncates each of its attributes at the content limit, which is 60 KB by default. When that happens, two companion attributes appear: `<attribute>_truncated` and `<attribute>_original_length`. For a Bash build log, which lives in `output`, look for `output_truncated` and `output_original_length`.

To identify the tool, go up one level. The event is recorded on a `claude_code.tool` span, and that parent span's `tool_name` attribute tells you which tool produced it.